**Where do `allowed_domains` and `blocked_domains` go in Managed Agents? In the environment's `networking` block?**

No, they belong to the tool. For `web_search` and `web_fetch` in Claude Managed Agents, three settings sit on the tool's `configs` entry in the agent toolset: `enabled`, `allowed_domains` and `blocked_domains`. The first turns the tool on or off (`enabled: false` disables it), and the other two are domain lists that admit or exclude sites.

The environment's `networking` block holds a separate list, `allowed_hosts`, which is easy to confuse with `allowed_domains`. Under `limited` networking `allowed_hosts` applies to these web tools as well, so a site that the agent needs goes in the environment's `allowed_hosts` and also in the tool's `allowed_domains`.